**Where tool runner compaction happens in v1 of the Anthropic Python SDK**

Summarising a conversation in the beta tool runner is now done by the API itself, with no additional client round-trip. This is server-side compaction, and version 1 of the Anthropic Python SDK adopted it in place of the client-side version. Calls to `client.beta.messages.tool_runner()` carried over from `0.x` therefore need to drop the `compaction_control=` argument and any use of the `CompactionControl` dict, since neither exists anymore, and configure the server-side feature:

```python
runner = client.beta.messages.tool_runner(
    ...,
    betas=["compact-2026-01-12"],
    context_management={
        "edits": [
            {"type": "compact_20260112", "trigger": {"type": "input_tokens", "value": 100_000}}
        ]
    },
)
```